Two helper functions, one for raising a cap and one for removing a cap, sit in the Python tooling of a theater's script-analysis service. They always run back to back against the same Claude workspace.

With the Claude Rate Limits API, both edits fit in one update when they concern the same rate limit group. This Python SDK call targets the Claude Opus 5.5 group, which also covers Claude Opus 5.6:

```python
import anthropic

client = anthropic.Anthropic()

entry = client.organization.workspaces.rate_limits.update(
    "rlt_01NwFawrTvAijwqn8AjKVBPS",
    workspace_id="wrkspc_01JwQvzr7rXLA5AGx3HKfFUJ",
    limits=[
        {"type": "requests_per_minute", "value": 2000},
        {"type": "input_tokens_per_minute", "value": None},
    ],
)
```

The first entry sets requests per minute to 2,000. The second clears the workspace's input-token override so that the organization's value applies again. The rate limit ID goes first as a positional argument, and `workspace_id` and `limits` follow as keywords. The call requires Admin API credentials and isn't available on Claude Platform on AWS.